**When git commands slow down a Claude Code status line**

Running `git status` or `git diff` can take a long time, and large repositories make it worse. In Claude Code, a custom status line script (the command whose output fills the bar at the bottom of the interface) is invoked often while a session is active, so a slow git call is repeated many times. The remedy is to write the git results into a temp file, read from that file on most invocations, and rerun git only at intervals. This technique is caching expensive operations.